`Base64ImageSource::with()` illustrates the static `with` constructor, the form that the Anthropic PHP SDK recommends for initializing value objects used with the Claude API. It accepts named parameters such as `data`. The SDK also provides builders, where an object is created with `new` and a method such as `withData` sets a value.

```php
// Recommended; "..." stands for the remaining named parameters
Base64ImageSource::with(data: 'U3RhaW5sZXNzIHJvY2tz', ...)

// Builder alternative
(new Base64ImageSource())->withData('U3RhaW5sZXNzIHJvY2tz')
```